Within is a plugin listed in the Claude marketplace, where it carries the tagline "Explore your org's processes" and an "Add to Claude" link. Its listing describes the plugin's job as bringing an organization's processes and operational knowledge into an AI assistant, so that an assistant such as Claude has access to that material about how the organization works.